A monitoring chart for a courier company's support bot is meant to show how much usage comes from Claude looking up tools. It reads `usage.server_tool_use` from each response and stays empty, although lookups clearly happen all day.

Nothing is broken. The tool search tool, the Claude Platform feature that finds and loads tool definitions on demand, runs server-side but isn't metered as a separate server tool. The response's `usage.server_tool_use` object therefore has no tool search field.

Usage appears as input tokens. Definitions that a search loads into context count the same way as any other tool definition, so three discovered tools add the tokens of three definitions. The developer points the chart at input tokens. For a count of searches, the bot can tally the `server_tool_use` blocks in response content that carry the search tool's name, such as `tool_search_tool_regex`.